Incident records can live in several places under Anthropic's On-Call Kit: per-incident channels, pager incidents, tickets, or, by default, threads in the on-call channel. The kit writes down which one a team uses, together with a note on how a human opens an incident (a "🔴 INC:" thread is the example given). Both details belong to the `incidents` row of `STACK.md`, the capability-to-connection map whose template is `templates/STACK.md` in anthropics/oncall-kit.